**The egress check script and runner kernel settings**

The egress check script for Claude Code's self-hosted Agent Proxy (public beta) checks, among other things, that a runner VM's kernel settings are in place. For a runner that runs directly on a Linux VM, those settings are the blocked `smc` and `rxrpc` kernel modules, Multipath TCP turned off, and the kernel's own DNS lookups turned off. There are two ways to get them ready: put them in the VM image, or write them on the VM and reboot before you start the runner.